Generating about 250K tokens in a single Claude Opus 5.5 response exceeds what the synchronous Messages API allows, since output there stops at 128K tokens. The same job fits under a beta limit of up to 300K output tokens. Reaching that limit takes a change of API together with a header: the developer submits the work to the Message Batches API and includes the `output-300k-2026-03-24` beta header.